Giving a large language model access to Cucumber Studio's testing platform is the job of a plugin found in the Claude plugin marketplace. That plugin works as a Model Context Protocol (MCP) server and connects to the platform through the Cucumber Studio API. Its name is Cucumber Studio MCP, and its marketplace page carries an "Add to Claude" link.